**Experienced backend dev here. Before I profile why the first bit of Claude's output is slow to appear, what variables should be on my list?**

The metric you're profiling is time to first token (TTFT): the interval between a language model receiving a prompt and generating the first token of its output. Factors that can influence it include:

- the size of the model,
- the capabilities of the hardware,
- network conditions,
- the complexity of the prompt.

The cause may therefore sit in the model, the infrastructure, the connection or the request itself. When comparing TTFT between two Claude API calls, keep in mind that a difference in any one of these could account for the gap.